Thirteen extra dollars per attempt was the largest jump Anthropic recorded when it gave coding agents more tokens per turn on its internal repository tasks: Claude Fable 5.2 went from $6 to $19 USD at list prices. Claude Fable 5.1 climbed from $8 to $13 USD, priced as a customer is billed with a 5-minute prompt cache. Claude Opus 5.5 changed least, from $3 to $4 USD at list prices. The change behind all three increases was lifting the output cap from 16,384 to 64,000 tokens.